The Claude API error `role 'system' is not supported on this model`, returned with status 400, means that the request put a `role: "system"` entry inside `messages` and the selected model does not accept such entries. Support depends on which model the request names in `model`. The feature behind this error is the mid-conversation system message, used for operator instructions that arrive during a conversation.